A bioinformatics developer switched Claude Code to his Claude Console account using the route that creates no API key. He now wants to confirm which login is in use, and he wonders whether this kind of login follows special rules.

The keyless Console sign-in, available in Claude Code v2.1.242 or later, leaves him with an Anthropic profile, which holds the OAuth token from his browser sign-in, instead of a stored API key. Everything else about profiles applies to it, including:

- where it ranks against his other credentials
- the `Profile` row shown in `/status`
- the features that need a claude.ai login

He types `/status` at the Claude Code prompt and looks for the `Profile` row. The point about claude.ai features matters to him, because the keyless sign-in also signed him out of any claude.ai login stored on the machine.